How can a Go program describe a code execution run on the Claude API when its printed output cannot be read? The exit code and the error stream are still available, so the status message is built from those two values. The Anthropic Go SDK exposes them as `b.Content.ReturnCode` and `b.Content.Stderr`. The situation is identified by the type string `"encrypted_code_execution_result"` in `b.Content.Type` on a `CodeExecutionToolResultBlock`.

```go
switch b.Content.Type {
case "code_execution_result":
    fmt.Println("stdout:", b.Content.Stdout)
case "encrypted_code_execution_result": // no readable stdout
    log.Println("exit code", b.Content.ReturnCode, "stderr", b.Content.Stderr)
default:
    log.Println("error", b.Content.ErrorCode)
}
```